Nearly every message to a laundry pickup service's assistant is brief: "Is my order ready?" or "Move my pickup to Thursday." Each one needs a sentence or two and perhaps one quick lookup. The developer already switched the assistant to Claude Haiku 5.5 on the Claude API because replies were too slow, and now wants to know which setting gets the most speed from that model.

The setting is the effort level. Claude Haiku 5.5 responds fastest at `low` effort, and that level suits two kinds of work in a customer support agent: chat and short tool tasks. The laundry service's traffic consists of exactly these, so `low` is the value to use.

The fit is specific to light work. For the most complex support scenarios, which need deep reasoning across long, multistep conversations, Claude Opus 5.6 is the suitable model.